**Q: We're still on Claude Fable 5.1. What evidence exists for a 16k versus a 64k output limit on that model?**

Two measurements from Anthropic apply, and they use different task sets. On a 100-problem subset of SWE-bench Pro, stratified from a 482-problem set, Claude Fable 5.1 at its default effort solved 94 problems at a 16,384-token cap and 94 at 64,000. That was one run per cap on August 26, 2026, and the result isn't comparable to scores on the 482-problem set.

On Anthropic's separate internal repository-task set, Fable 5.1 cost $8 USD per attempt at 16,384 tokens and $13 USD at 64,000, priced as a customer is billed with a 5-minute prompt cache. Don't pair the SWE-bench Pro solve counts with those internal costs.